Priya runs marketing for a small outdoor-gear shop and has started looking at advertising inside ChatGPT. She wants help learning how campaigns there work, and she wonders whether the tool she found in the Claude marketplace comes from OpenAI itself.

It does not. OpenAI Ads Optimizer by Automations.app is a plugin listed in the Claude marketplace on claude.com. Its listing describes it as independent educational skills, made by Automations.app, for OpenAI ChatGPT Ads, and says it is "Not affiliated with or endorsed by OpenAI." Priya should therefore read its guidance as Automations.app's teaching material and not as OpenAI's own word. If she decides to use it, the plugin's listing page has an Add to Claude button.